# Two axes to check before sending `temperature` or a thinking budget

Whether the Claude API accepts an older parameter depends on the model and, sometimes, on the API version (`2023-06-01` or `2026-10-21`). The parameters in question are the sampling trio (`temperature`, `top_p`, `top_k`) and the fixed thinking budget, `thinking: {type: "enabled", budget_tokens: N}`.

| Model | Sampling parameters | Thinking budget |
| --- | --- | --- |
| Claude Haiku 4.5 | Accepted only on `2023-06-01` | Accepted on every version |
| Claude Haiku 5.5 | 400 for non-default `temperature` or `top_p` and for any `top_k`; on `2026-10-21`, 400 for any value of all three | 400 |
| Claude Sonnet 5.6 | Removed; a default value can be accepted before `2026-10-21` | 400 |
| Claude Opus 5.6, Opus 5.5, Opus 5, Opus 4.8, Opus 4.7, Fable 5/5.1/5.2 | Removed; 400 | 400 |

Assistant prefill splits the Haiku models the same way as the budget does: Claude Haiku 4.5 accepts it on every API version, and Claude Haiku 5.5 returns a 400.

For the models in the last two rows, delete the sampling parameters and swap the budget for adaptive thinking:

```json
{"thinking": {"type": "adaptive"}}
```

Developers who used a small budget to limit thinking are often tempted to try `{type: "disabled"}` next. That attempt also fails on Claude Opus 5.5, Claude Opus 5.6 and Claude Sonnet 5.6, at every effort level, and for the two 5.6 models on Amazon Bedrock as well. The Claude Opus 5.5 error names the offending value: `"thinking.type.disabled" is not supported for this model. ...`, or `"thinking.type.enabled"` for the budget form. On these three models, omit `thinking` and lower `output_config.effort`.